Six tools make up the set offered by one Claude marketplace integration for searching and interacting with company knowledge. Two have "card" in their names, `update_card` and `get_card_by_id`. The other four are `search_documents`, `answer_generation`, `create_draft` and `list_knowledge_agents`. All six belong to the Guru MCP Server and are listed at claude.com/marketplace/plugins/guru.